Tomás runs the platform team at a software company and does his administrative work in Claude Console. He suspects that other teams have set up their own Claude organizations with company email addresses, and he wants to check without leaving Console.

In Claude Console, the place to look is the Identity and access section at platform.claude.com/settings/identity. Tomás clicks "Domain memberships" in the Domains section and sees information about the verified domains and their usage across Claude organizations, which he can also download as CSV or JSON.

The page depends on a parent organization, the entity that stores SSO settings and at whose level domains are verified. A Console organization doesn't get one automatically. It's either merged into a Team or Enterprise plan's parent organization, or, without such a plan, the company requests one from Anthropic's Sales team.